**Q: I came across an Agility CMS entry while browsing the Claude marketplace. What does it actually do?**

The Agility CMS connector, listed in the Claude marketplace on claude.com, is an MCP server, which is a service that exposes tools an AI assistant can call. It gives the assistant authenticated access to your Agility CMS instances. With it, developers and marketers can model content, author pages, publish updates and manage media by describing what they want in natural language instead of clicking through admin screens. The listing's tagline is "AI pipelines for developers and marketers," and it says the work can span multiple Agility CMS instances.